### Four steps for copying one streamed turn

To keep a history from which a failed streaming run can restart, a Python application using the Claude API's beta tool runner repeats a fixed sequence for every stream the runner yields:

1. Obtain the turn with `message = stream.get_final_message()`.
2. Add `message` to the history as the assistant turn.
3. Inspect `message.stop_reason`; values other than `tool_use` and `pause_turn` end the loop here.
4. For a continuing turn, add what `runner.generate_tool_call_response()` returns, unless it is `None`.

Step 4 executes the tools, which is why it follows the check. The sequence is the runner's history-mirroring order.